# Decision Guide: Extract or Synthesize Your Agent Skill?

An effective Agent Skill (instructions that an agent loads from a `SKILL.md` file) rests on real expertise, which means domain-specific context must enter the creation process. Two routes bring it in, and the material you have points to one of them.

**You have a body of existing knowledge: synthesize.** Feed it to an LLM and ask for a skill. Useful inputs are:

| Material | Examples or benefit |
|---|---|
| Internal writing | Documentation, runbooks, style guides |
| Technical definitions | API specifications, schemas, configuration files |
| Code review comments and issue trackers | Capture recurring concerns and what reviewers expect |
| Version control history | Patches and fixes especially, which reveal patterns through what actually changed |
| Real-world failure cases | Include how each was resolved |

Choose project-specific material over generic references. For a data pipeline, the team's actual runbooks and incident reports yield a better skill than a general "data engineering best practices" article does, since only they record that team's schemas, failure modes and recovery procedures.

**You can perform the task alongside an agent: extract.** Carry out the real task in conversation and then capture the pattern. Four things deserve attention: the steps that succeeded, the corrections you gave (such as "check for edge case Z" or "use library X instead of Y"), the formats of the incoming and outgoing data, and the project facts, conventions or constraints you had to tell the agent because it did not know them.